Claude Mythos models don't get compaction (beta; older conversation context is condensed automatically) on every cloud platform. Claude Models on Google Cloud (Anthropic managed) lists Claude Mythos 5.2, Claude Mythos 5.1 and Claude Mythos 5 for the Messages API and for Managed Agents alike. Claude Platform on AWS lists no Claude Mythos model for either API.